Haiku 4.5 with an Opus 4.6 advisor, a setup in which Haiku runs the task and consults Opus for guidance, trailed Sonnet 4.6 solo by 29% in score but cost 85% less per task in an evaluation that Anthropic reported on April 9, 2026. The advisor added cost compared with running Haiku 4.5 alone. The combined price was still a fraction of Sonnet's, and Anthropic considers the pairing a strong option for high-volume tasks that require a balance of intelligence and cost.